**From Independent Districts to Shared Models: Panorama's Path in Three Steps**

Panorama, a company that makes AI tools for K-12 educators, is the subject of a customer case study by Anthropic. Its account can be read as a sequence from a structural problem to a plan.

**Step one: the starting condition.** The case study reports that 14,400 school districts operate independently. No centralized approach exists for addressing the educational challenges that are widespread among them. Within districts, student data is fragmented across systems, which creates barriers to identifying students who are struggling and to providing support in time.

**Step two: the model choice.** Panorama selected Claude, which it runs in Amazon Bedrock, on the grounds of performance quality and security capabilities. John Kennedy, formerly founder and CEO of Mesa (acquired by Panorama in 2023), reports that Claude did better than alternatives in Panorama's internal evaluations and also met the company's strict security requirements. This is Panorama's own finding, and the case study names no Claude version for it.

**Step three: the plan.** Kennedy describes the work under way: "We're creating implementation models based on real educational data that districts can share, establishing clear pathways for responsible AI adoption." Panorama's broader aim is to increase capacity in K-12 education when it is most needed. It hopes to reduce teacher burnout and enable personalized learning experiences, and its chosen means is the development of education-specific AI implementations.